**`ask` persists on approved calls; check for your confirmation**

`ask` remains the `evaluated_permission` of a Claude Managed Agents custom tool call even after you approve it, so the value alone can't tell a reconnecting client whether approval is still needed. Search the session's events for your earlier `user.tool_confirmation`. If one exists, send only the `user.custom_tool_result`. When the search uses `events.list()`, accept a confirmation only if it has a `processed_at`.